**Zoom's two OAuth endpoints**

`https://zoom.us/oauth/authorize` and `https://zoom.us/oauth/token` are separate Zoom OAuth endpoints with different jobs. The first handles authorization and the second handles token exchange. The Team Chat API OAuth troubleshooting guide in the Zoom plugin, a partner-built Claude plugin in Anthropic's knowledge-work-plugins repository, tells developers to keep this endpoint split correct. It lists the point among the checks for an "Invalid redirect" or redirect mismatch error.